Meera has joined a team that writes its backend services in Rust, and she does most of her coding with Claude Code. She wonders whether Anthropic offers anything that brings Rust-specific understanding of code into that tool.

The answer is rust-analyzer-lsp, a plugin kept in the `plugins` folder of Anthropic's GitHub repository anthropics/claude-plugins-official. Its README describes it as a "Rust language server for Claude Code, providing code intelligence and analysis." That matches her goal on both counts: the language is Rust, and the product it serves is Claude Code.

The location also tells Meera who is behind it. In that repository, `/plugins` holds the internal plugins that Anthropic develops and maintains, so she can find this one at `plugins/rust-analyzer-lsp`.